On June 20, 2024, developers using the Claude API, Amazon Bedrock, or Vertex AI gained access to a new Anthropic model. That model was Claude Sonnet 3.5. Availability on that date was not limited to Anthropic's own API, since Amazon Bedrock and Vertex AI were included as well.